`tool_reference` content blocks can be placed in the `content` array of an ordinary `tool_result`, and that's how a custom client-side search tool reports its findings to the Claude API. Each block names one discovered tool in `tool_name`. Every name must correspond to a definition in the request's top-level `tools` parameter, which normally carries `defer_loading: true` so that the tool stays out of context until found.

```json
{
  "type": "tool_result",
  "tool_use_id": "toolu_your_tool_id",
  "content": [{ "type": "tool_reference", "tool_name": "discovered_tool_name" }]
}
```